**Q: Do I need one of the expensive Claude models for tool calling and non-English users, or are those available lower down?**

They're available on every one of Anthropic's four latest large language models. Claude Fable 5.2, Claude Opus 5.6, Claude Sonnet 5.6 and Claude Haiku 5.5 each support tool use and multilingual work, take text and images as input, and return text. Their size limits match as well: a context window of 1M tokens, and up to 128K output tokens on the synchronous Messages API. What separates them is intended workload, price, comparative latency and a few defaults, so pick on those grounds.